# Upgrade checklist: access and permission changes in Claude Code 2.1.288 and 2.1.290

Use this list when moving Claude Code, Anthropic's agentic coding tool, from a version before 2.1.288 to 2.1.290. Each item concerns who may set a value, what an agent can reach, or when the user must act.

- [ ] **Search repositories for `CLAUDE_CODE_DISABLE_ATTACHMENTS`.** After 2.1.290, a value in a repository's `.claude/settings.json` or `.claude/settings.local.json` can no longer set it. Three places remain able to: the shell, user settings and managed settings.

- [ ] **Review what the `claude-api` skill's Managed Agents examples do.** Release 2.1.290 changed them to use the `auto` permission policy and to turn the web tools off unless the agent needs them.

- [ ] **Expect a re-authenticate prompt from MCP servers.** Release 2.1.288 added one for the case in which a server asks for more OAuth scope during a tool call.

- [ ] **Confirm MCP URL prompts by hand where required.** Some servers can't report when the user is done. For those, 2.1.288 made the tool call wait for "I'm done, continue" before it goes on, which lets the user finish in the browser first.

- [ ] **Check host variables in cloud sessions.** The built-in `gh api`, which 2.1.288 added for cloud images with no GitHub CLI, refuses a non-github.com host in `GH_HOST` or `GH_REPO` as of 2.1.290. Pass `--hostname` or a full URL instead, and expect a note on stderr for requests to other hosts.